You upload a custom Agent Skill to Claude Platform without giving it any label, yet it still has one, derived from the `name` in `SKILL.md`. Had you wanted different wording, you could have supplied your own text of up to 255 characters, even text that another Skill in the workspace already uses. The optional creation field behind this behavior is `display_name`.